`claude plugin list [options]` is the Claude Code shell command that shows installed plugins along with each one's version, scope, and status. Adding `--json` prints the list as JSON. Two further flags depend on it: `--available`, which also lists marketplace plugins that aren't installed or are installed only for other projects, and `--data-size`, which measures saved data directories. Neither has any effect without `--json`.

```bash
claude plugin list
claude plugin list --json
```